Someone building a Claude Code plugin may need to understand plugin architecture (the plugin-structure skill), integrate MCP servers into a plugin (mcp-integration), build specialized subagents (agent-development), create slash commands (command-development), build automation hooks (hook-development) or create a properly structured new skill (skill-development). These six plugin-development skills all come from one official plugin, plugin-dev, as listed in the claude-automation-recommender skills reference in the claude-code-setup plugin.